To restrict how much of the API an integration can reach, Zoom attaches scopes to OAuth access. A developer will meet two styles of scope string, and both remain in active use. The shorter style, seen in `meeting:write:admin`, is called Classic. The four-part style, seen in `meeting:write:meeting:admin`, is called Granular and is the newer of the two. This distinction is laid out in the scopes architecture guide of the Zoom plugin's OAuth skill, a partner-built plugin in the anthropics/knowledge-work-plugins repository.